Copying the flow field example is a mistake that Claude is warned against when it makes p5.js generative art. Uniqueness belongs in the algorithm, which should be whatever the algorithmic philosophy written for the request demands, while the exact UI structure and Anthropic branding carry over from the template. Treating the template as a starting point rather than as inspiration is a critical reminder in the algorithmic-art skill, part of Anthropic's GitHub repository anthropics/skills.